**Why a customer's organization may be missing from the list**

A customer who wants to link a particular Claude organization might not find it among the choices. The choices depend on the Claude account in use: only that signed-in account's organizations are offered. The selection matters, because the organization picked is the payer. This screen is the approval page of Linked billing, a Claude Platform OAuth beta, where the customer signs in when necessary, chooses the organization and gives approval.